A wedding photographer once built a client spreadsheet with so many sheets and columns that she stopped filling it in. She wants something she will keep using this time.

For owners with no CRM (customer relationship software), the crm-autopilot skill in Anthropic's Small Business plugin has Claude build a lightweight version with four tabs. Contacts lists the people, Deals lists the work being pursued, Activity logs emails, calls, meetings and notes, and Queue is a filtered view of open deals that lack a next step or have an overdue one. The skill tells Claude to resist adding more. Its reason is that every extra field is one that goes stale and makes the sheet feel like homework.